A platform engineer at a software consultancy is asked for a chart of Claude spending per customer. Staff already fill in a `client` label in Claude Desktop on 3P, but he doesn't know which field in the telemetry holds it.

That label is a usage tag (beta), defined by the administrator and filled in by users. Once the export is set up, the collector that receives the telemetry gets each value as an attribute named `claude.project.` followed by the tag's name. The `client` tag arrives as `claude.project.client`. The prefix stays the same whether the tag is on a project, a chat, or a session, so one attribute covers all three.

For the chart, he sums the `claude_code.cost.usage` metric by `claude.project.client`. Usage tags need Claude Desktop 18.57950.1 or later, and tags on chats and sessions need 19.28495.1 or later.